Which of our calls can say who they're for? That question came from a team building a comic-shop inventory describer on Amazon Bedrock. It has a streaming chat through `Converse`, a one-shot `InvokeModel` call, a newer service on `bedrock-mantle`, and a weekly bulk job.

A user profile ID attributes a request to an end customer, here a comic shop. Support on Amazon Bedrock breaks down as follows:

- **Claude in Amazon Bedrock (`bedrock-mantle`):** user profiles work.
- **Claude on Amazon Bedrock (`bedrock-runtime`):** they work with the Messages API, `InvokeModel` and `Converse`, including streaming.
- **Batch inference jobs:** leave the ID out.

The chat, the one-shot call and the newer service can all carry the ID in the request body, provided the model isn't Claude Opus 4.1, which doesn't accept it. The weekly bulk run, a batch inference job, goes without the ID, so it isn't attributed to any shop.